**A tour of three Files API requests: upload, content download and delete**

The Claude Files API stores a file once and identifies it by a `file_id`. Three requests put content in, take it out or remove it, and each has its own rules.

`POST /v1/files` uploads. Without the old beta header `files-api-2025-04-14`, the file part may omit `Content-Type`, and the API detects the type. A request that carries that header has to state it. The upload form also accepts `expires_in_seconds`, an integer from 3,600 (1 hour) to 7,776,000 (90 days) that schedules automatic expiry. Leave the field out and the file stays until someone deletes it. Expiry manages a file's lifecycle and does not guarantee deletion, because the underlying content may be retained for a limited period for safety review before it is permanently deleted.

`GET /v1/files/{file_id}/content` downloads. It works only for files whose metadata shows `"downloadable": true`, which are the files created by skills or the code execution tool. Asking for your own upload back produces a 400 error.

`DELETE /v1/files/{file_id}` removes a file ahead of its scheduled expiry. Used on a file that has already expired, it clears the metadata at once, without the wait of up to 30 days. Nothing restores a deleted file. API access ends shortly after the call, although the file may persist in active Messages API calls and their tool uses, and deletion follows Anthropic's data retention policy.

These same three requests are what the Compliance API's Activity Feed records, as `platform_file_uploaded`, `platform_file_content_downloaded` and `platform_file_deleted`. The feed covers operations from the Claude Console, a CLI sign-in or a Developer API key, and only while the Compliance API is on. List and metadata requests leave no entry.